**Q: What comes back from a PagerDuty Pre-Commit Risk Score run? Just a number?**

You get a number plus supporting detail. The PagerDuty Pre-Commit Risk Score plugin, which assesses uncommitted code changes against PagerDuty incident history through its `/risk-score` command, outputs a structured risk assessment with four parts:

- a score on a 0-5 scale
- incident context
- structural risk signals, which the plugin identifies in your diff
- actionable recommendations

PagerDuty, the plugin's maker, lists all four as parts of the assessment, so the 0-5 score arrives together with the incident context and the recommendations.